**Read-only** is a repository access level in Claude Tag for GitHub repositories that Claude should read but not change. In a channel, the Claude GitHub App, which is Claude's own GitHub identity, can still clone a read-only repository and read its issues and pull requests. It can't push, open pull requests, or comment. One exception matters: the level has no effect in one-to-one DMs from members who have connected a Claude account, since those DMs run on the member's own account.